**The bundle applies to our channel, so does Claude Tag discover the gateway's endpoints by itself, or do I need to describe them somewhere?**

Applying the bundle gives access, but Claude also has to be told that the gateway exists. Add a line to the custom instructions of the scope where the bundle applies, along these lines:

```text
Internal APIs are behind https://gateway.example.com. Call GET /list-services there to see what is available.
```

Replace the address with the one you registered. Anthropic's sample gateway (Python, `anthropics/claude-tag-wif-gateway-sample` on GitHub) serves `GET /list-services` for exactly this purpose. If you have an OpenAPI document describing your services, naming it in the instructions works as well.